**Q:** The migration date on our domain claim is different from the one I wrote down. Is a date change recorded anywhere?

**A:** Yes, in the Claude Compliance API activity feed (`GET /v1/compliance/activities`). A domain claim is a claim over personal accounts on verified domains, and a pending one has a migration deadline. The `domain_claim_deadline_updated` activity (the `DomainClaimDeadlineUpdated` object) records that this deadline was moved by Anthropic staff or an automated process.

The move can be to a later or an earlier date, so don't assume an extension. The `action` field is `"extended"`, `"shortened"` or `"unspecified"`. The optional `previous_deadline_at` and `deadline_at` fields give the deadline before and after the change, and `domain_claim_id` names the claim.